**I'm brand new to Deepgram and found it through the Claude Cookbooks. Before I pick an SDK, what else does the cookbook suggest I look at?**

The Deepgram README in the Claude Cookbooks (`anthropics/claude-cookbooks`) recommends four getting-started resources in addition to Deepgram's SDKs, its software development kits. The API Playground is at playground.deepgram.com. Starter apps are collected in a GitHub organization named `deepgram-starters`, at https://github.com/deepgram-starters. Deepgram's documentation is hosted on developers.deepgram.com, with the link going to https://developers.deepgram.com/documentation/. Finally, the blog posts are at deepgram.com/learn. The README presents these, together with the Python, Node, .NET and Go SDKs, as "some of our favorite resources for getting started."